**`cache_control` rejected on a mid-conversation system message**

`cache_control` is the prompt caching marker that Claude Code attaches to `system` blocks and `messages` entries, including `role: "system"` entries added mid-conversation. When the upstream provider behind an LLM gateway rejects only the marker on such a system message, Claude Code keeps the system messages and retries once with the marker moved. It places the marker on the last entry in `messages` that isn't a system message, both in that retry and in later requests until Claude Code exits.